Under the `cease-desist` skill in the `ip-legal` plugin of `anthropics/claude-for-legal`, the cease-and-desist letter drafted in send mode is an external deliverable that goes to the counterparty. It therefore must not include the header `PRIVILEGED & CONFIDENTIAL — ATTORNEY WORK PRODUCT`. Documents that stay inside the practice keep that header, per the `## Outputs` part of the plugin config: the internal draft, the pre-send brief and the triage memo.